**Q: We enroll children, and some will reach adulthood before the study ends. I believe the protocol has to cover consenting them again. True?**

True for the NIH/FDA clinical protocol template in the clinical-trial-protocol skill of Anthropic's anthropics/healthcare repository. Section 10.1.1.2, Consent Procedures and Documentation, tells the writer to address re-consent processes for children who become adults or emancipated during a study, so emancipation is covered along with reaching adulthood. There is a cross-check to make as well: when it describes consent plans and special considerations for children or other vulnerable participants, Section 10.1.1.2 should be consistent with Section 5.5, Strategies for Recruitment and Retention.